**Q: Every morning I log in to my Windows virtual desktop at work, and Claude Desktop has forgotten me. I'm signed out, my sessions are gone, and my SSH connections need adding again. Why?**

Those symptoms match a virtual desktop that isn't persisting Claude Desktop's data folders. Without them, the data is lost at each Windows sign-in: you sign in to your Claude account again, your list of local and SSH sessions in the Code tab disappears, and you re-add your own SSH connections. Claude Desktop also can't rejoin a task that is still running on a remote machine.

Ask your administrator to persist `Claude-Data`, `Claude-3p`, and `Packages\Claude_pzs8sxrjxfjjc` under `%LOCALAPPDATA%`. Roaming profiles exclude `%LOCALAPPDATA%` by default.